**Where Claude apps gateway keeps session state on AWS**

Session state for the developers who sign in to Claude apps gateway from Claude Code needs a store. In the AWS example deployment, that store has no public access and lives in private subnets, where the gateway also runs on ECS Fargate or EKS. The gateway's connection URL for it is kept in AWS Secrets Manager. The resource that plays this role is an Amazon RDS for PostgreSQL instance.